**Can we get usage numbers for Claude Desktop on 3P without sharing conversations?**

*Hi! Our team runs Claude Desktop against a third-party provider, and I'd love some idea of how much it's being used. Is there a built-in option, and what would leave our machines if we used it?*

Yes, provided your organization manages Claude Desktop on third-party (3P) mode from the Enterprise Admin Console, the Anthropic-hosted console under **Organization settings** on claude.ai. Such an organization can turn on usage analytics. Each user's app then reports counts of sessions, tokens and estimated cost to Anthropic. Prompt, response and file content are all left out of those reports. While the feature is on, Anthropic also records settings downloads by Claude Code outside Claude Desktop.